# Decision guide: is this log line noise in the workshop's fictional stack?

This guide applies to the fictional e-commerce stack in "Ship Your First Managed Agent", an unmaintained workshop sample in Anthropic's anthropics/cwc-workshops repository on GitHub. In the workshop's scenario, three pages fire inside half an hour at 2am: inventory is slow, checkout is slower and cart is throwing errors. The file `memory-seed/known-noise.md`, sample seed content for the workshop's SRE agent, names log entries that look alarming yet cause nothing. Its rules can be applied as three questions.

**Is it a `healthcheck OK` debug line?** If so, it is noise. The file says these lines are volume only and attaches no condition.

**Is it a `GC pause` warning?** Check the duration. Under 400ms, the warning is normal, whichever service logged it. A 250ms pause would therefore count as noise. A pause of 400ms or more falls outside that entry, and the file gives no verdict on it.

**Is it `upstream identity-provider timeout` from auth?** Check how long it has gone on. The expected pattern is a minute or two, a few times a week: idp.internal blips, the circuit breaker opens and closes, and logins come back by themselves without a page. A two-minute episode fits that pattern and can be ignored. The instruction to ignore it stops applying once the timeouts last more than five minutes, so a seven-minute episode would not be covered.

**Is it none of these?** The known-noise list has only those three entries and says nothing about other log lines.

These thresholds belong to the sample's invented services and are part of the workshop's fiction.